An equipment-rental company's C# back office shells out to curl whenever it manages its Claude organization: listing workspaces, checking keys, and pulling monthly spend. The developer would like to delete every one of those shell calls.

Most can go. On August 26, 2026, the Admin API, which manages an organization's resources, became available under `client.beta.organization` in the Python, TypeScript, C#, Go, Java, PHP, and Ruby SDKs. The `ant` CLI gained it as well. Workspaces and API keys were among the covered resources, so those calls move into the C# SDK.

The monthly spend job stays as it is. Usage and cost reports remained curl-only in that release, and so did the Claude Enterprise user-management and analytics endpoints. The CLI and SDKs read an Admin API key from `ANTHROPIC_API_KEY` or an `org:admin` OAuth token from `ANTHROPIC_AUTH_TOKEN`.